# Troubleshooting: `ant` does not use the profile you selected

A profile is a named set of settings and credentials that the Anthropic CLI (`ant`) keeps on disk. It can be chosen with the `--profile <name>` flag or the `ANTHROPIC_PROFILE` environment variable, and the two behave differently.

**Symptom: `ANTHROPIC_PROFILE` is set, but requests use an API key.**
With the environment variable, `ANTHROPIC_API_KEY`, `ANTHROPIC_AUTH_TOKEN` and `ANTHROPIC_BASE_URL` still win over the profile. Unset those variables, or switch to the `--profile` flag on `ant` 2.17.0 or later, which makes the request ignore all three.

**Symptom: requests go to an unexpected host.**
`ANTHROPIC_BASE_URL` and `--base-url` both override the API host. A leftover `ANTHROPIC_BASE_URL` in the shell continues to apply under `ANTHROPIC_PROFILE`.

**Symptom: `--profile` fails even though `ANTHROPIC_API_KEY` is exported.**
From 2.17.0 this is intended. The request fails when the named profile does not exist or is not logged in, and the exported key is no fallback. The exception is a credential passed through `--api-key-stdin` or `--auth-token-stdin`.

**Symptom: `--profile` does not override an exported key.**
The overriding behavior begins with `ant` 2.17.0, so check for an older install. On Linux, WSL and macOS, rerunning the install script upgrades to the latest release without sudo, and ending it with `sh -s X.Y.Z` selects a specific version:

```sh
curl -fsSL https://platform.claude.com/install/ant.sh | sh
```

**Symptom: `ant beta:worker` disregards the flag.**
That command ignores `--profile`, so the flag cannot be used to pick its credentials.